**What replayed reasoning must agree with**

Four things get recorded when a model such as Claude Mythos 5.2 emits a `thinking` block through the Claude API: the messages that came before the block, the tool set, the top-level system prompt, and the producing model itself. They are stored in the block's `signature`. Sending the block back is therefore not enough by itself, since the API recomputes the record from whatever the client sent this time and requires it to match. This verification of replayed reasoning is called preserved thinking, and only models with that feature, Claude Mythos 5.2 among them, apply it.